**Who's who in Workload Authorization Grant: authors and early users**

Workload Authorization Grant (WAG) is an open standard for agent access, proposed as an IETF draft and built on OAuth, which most apps already use to grant access. Anthropic's announcement of December 8, 2026 named the organizations that wrote the draft and some that use it.

**The authors.** The draft was co-authored by engineers from Anthropic, Defakto, Okta, OpenAI, and Ping Identity.

**The gap WAG addresses.** In Anthropic's account, authorization today frequently presumes a person behind each request. An agent serving one person can use that person's sign-in, so the presumption works in that case. Agents serving teams and organizations are where it breaks down, as they often depend on a service account or a shared API key. WAG gives each agent a credential of its own instead.

**Datadog.** Datadog appears on both ends of a WAG connection. Its agents are built on Claude Managed Agents, an agent platform that issues WAGs, and they sign in to Datadog's MCP server with WAG in order to complete tasks for users.

**CVS Health.** CVS Health also builds agents on Claude Managed Agents, and it uses WAG to link them to internal MCP servers. The setup is part of the company's supported reference architecture, so an administrator does not have to configure each agent by hand when teams across the organization build one.